When a seasonal campaign ends, Noor, a marketing systems admin, wants to take Claude's advertising tools out of one Slack channel while other teams keep them. She also isn't sure where else they are in use.

The tools sit in a Claude Tag bundle, and the Claude Tag API (beta, Claude Enterprise plans) calls the places it applies targets. `GET /bundles/{bundle_id}/targets` lists the channels and workspaces the bundle is attached to, and `POST` on the same path attaches it to a channel or workspace. To detach, she uses a `write:claude_tag` key:

```bash
curl -X DELETE \
  "https://api.anthropic.com/v1/organizations/claude_tag/bundles/$BUNDLE_ID/targets/$TARGET_ID" \
  -H "x-api-key: $ANTHROPIC_API_KEY" \
  -H "anthropic-version: 2026-10-21" \
  -H "anthropic-beta: experimental-claude-tag-2026-10-21"
```

`TARGET_ID` is the `id` that attaching the bundle returned, so her scripts should save it whenever they attach.